**Will a proxy-only network break the speed option?**

At a shipping firm, laptops can't reach the internet directly, and outbound traffic passes through an HTTP proxy that Claude Code is configured to use. Eun-ji, who supports the developers, expects this to rule out the faster responses they have requested.

They want fast mode, which makes supported models up to 2.5x faster at a higher cost per token. On the Anthropic API, Claude Code first sends an availability check to `api.anthropic.com`. The check ignores `ANTHROPIC_BASE_URL`, but it does use a configured HTTP proxy. A network block makes it fail only where `api.anthropic.com` is unreachable even through the proxy.

Eun-ji's job is to confirm that the proxy lets that host through. One trap remains: if a proxy answers the check with its own page, such as an HTTP 200 block page, Claude Code reads it as the organization having fast mode disabled.